A new hire at a camping-gear rental company wants to see everything that can be tuned in the Helm install that connects Claude to the bookings server. So far, the approach has been guessing setting names and pasting them at the end of `values.yaml`.

For the Claude Enterprise MCP tunnel stack, running `helm show values` with the chart's address, the one used to install it, prints all of the chart's values. That ends the guessing.

The pasting habit carries a separate risk. When a key appears twice in `values.yaml`, Helm keeps only the last block and prints no warning. A second `gateway` key at the bottom would therefore discard the earlier block, including the proxy settings under `gateway.config`. New settings should be merged into the existing key so that each key appears once.